**The Claude apps gateway in Claude Code 2.1.281**

Claude Code 2.1.281, released on September 23, 2026, changed how the Claude apps gateway reaches Amazon Bedrock and how it handles Claude Desktop configuration. An upstream is a backend that the gateway sends model requests to, and two of the additions applied to Bedrock upstreams.

The first was `assume_role`. With it, the gateway called Bedrock as an IAM role that it assumed through STS. The role could live in another AWS account if needed, and the gateway could optionally use one session per developer.

The second was `guardrail: {id, version}`, which applied an Amazon Bedrock guardrail to every request sent through the Bedrock upstreams. It came with an all-or-none rule: it had to be set on all Bedrock upstreams or on none of them.

For Claude Desktop, the gateway's `desktop` policy blocks gained support for newer Desktop keys, among them `blockReadsOutsideWorkingDirectories` and `disableBypassPermissionsMode`. The gateway config also gained `telemetry.resource_attributes`, which put fixed labels on the telemetry of Claude Desktop sessions and `/login` sessions.

One change made startup stricter. From this release, the gateway refused to start when an entry in `managedMcpServers` had an `envHelper` path beginning with `\??\` or `/??/`. The Claude Desktop version current at the time refused to run a path in that form, and the gateway now rejected it at startup.